`/discord:access pair <code>` completes pairing in the Claude Code Discord plugin. The code comes from the bot: while Claude Code is running with `--channels`, the user sends the bot a DM on Discord and it replies with a pairing code. The user then enters the command in the Claude Code session:

```
/discord:access pair <code>
```

After that, the next DM reaches the assistant. When the bot doesn't respond, the thing to check is that the session is running with `--channels`.